**How do I label a Managed Agents run and attach my code to it when it starts? My sessions all look alike right now.**

Both are options on session creation. In the TypeScript SDK for Claude Managed Agents, `client.beta.sessions.create` takes `title`, which names the session, and `resources`, which attaches things such as a GitHub repository. With `agent` and `environment` returned by earlier create calls:

```typescript
const session = await client.beta.sessions.create({
  agent: { type: "agent", id: agent.id, version: agent.version },
  environment_id: environment.id,
  async_tools: { type: "enabled" },
  title: "Code review session",
  resources: [
    {
      type: "github_repository",
      url: "https://github.com/owner/repo",
      mount_path: "/workspace/repo",
      authorization_token: process.env.GITHUB_TOKEN,
      checkout: { type: "branch", name: "main" },
    },
  ],
});
```

The agent must already exist before you make this call. `agent` references it by ID and version, or you can pass the shorter `agent: agent.id`. `environment_id` points to the environment that the session uses.